**`sandbox.credentials` in the Claude Agent SDK for TypeScript**

`sandbox.credentials` is a setting that governs credentials in sandboxed commands. The Claude Agent SDK for TypeScript added it to its settings types in version 0.3.187, for configuring the denial of credential files and environment variables. Version 0.3.199 then extended the types with `mode:"mask"` and a per-credential `injectHosts`, which serve to inject masked credentials into sandboxed commands.